The house practice profile, written by the cold-start interview of Anthropic's `litigation-legal` plugin (anthropics/claude-for-legal), has three pillars. Risk calibration covers appetite, materiality thresholds, reserve/disclosure triggers, settlement authority, insurance profile and the severity-likelihood matrix. Landscape covers the company, geographies, regulated status, dispute patterns, frequent adversaries, the outside counsel bench and internal stakeholders. House style covers board/audit committee memo format, reserve memo format, outside counsel directive style, privilege conventions and escalation norms.